**Q: I heard the small-business plugin includes a finished sample page. Can I paste the whole file in when publishing with the Artifact tool?**

The sample exists, but pasting all of it would be a mistake there. Anthropic's small-business plugin provides `reference/artifact-example.html` in its `shared` directory. It is a complete working page that uses every component of the house style, and it is intended for copying structure directly.

The example is a standalone file with a full doctype/head/body skeleton so that it opens in a browser. Some publishing surfaces wrap content in their own document skeleton, and the Artifact tool is one of them. In that case, copy only the styles and the body content, and never the doctype, html, head or body tags themselves.